# Worked example: previewing agent messages in Claude Managed Agents on Amazon Bedrock

A chat interface needs to show an agent's reply while it is being written. In the Claude Managed Agents beta on Amazon Bedrock, a stream connection opts in to previews with the `event_deltas[]` query parameter, shown here with its brackets URL-encoded:

```bash
curl "https://bedrock.$AWS_REGION.amazonaws.com/anthropic/v1/sessions/$SESSION_ID/events/stream?event_deltas%5B%5D=agent.message" \
    -H 'anthropic-version: 2026-10-21' \
    -H 'anthropic-beta: managed-agents-2026-04-01' \
    --aws-sigv4 "aws:amz:$AWS_REGION:bedrock" \
    --user "$AWS_ACCESS_KEY_ID:$AWS_SECRET_ACCESS_KEY" \
    -H "x-amz-security-token: $AWS_SESSION_TOKEN"
```

**The normal case.** The agent initiates a model request, which `span.model_request_start` marks with its `type`, `id` and a date-time `processed_at`. An `event_start` opens the preview and carries nothing except the type and id of the event being previewed. Zero or more `event_delta` events with that same event id follow, and the interface appends their fragments. The finished event, called the buffered event, normally concludes the preview. Its id equals the deltas' `event_id`, and it carries the complete content. `span.model_request_end` reports that the model request completed.

Deltas are best-effort and may stop early, so the interface should replace its accumulated text with the buffered `agent.message` instead of trusting the fragments to be whole.

**The early ending.** Suppose an error or an interrupt stops the model request mid-stream. No buffered event is produced. The request's terminal `span.model_request_end` closes the preview, and the interface has to treat that event as the signal to stop waiting.

A connection opened without `event_deltas[]` receives neither `event_start` nor `event_delta`, and neither event ever appears in event history.